`run_loop`, the main function of Anthropic's Python example for async tools on the Claude Messages API, prints each response's `text` blocks and then takes one of three paths. An unexpected `stop_reason` returns without storing the response in `messages`. A response without `tool_use` blocks leads to a wait for late results from slow calls. A response with calls gets them answered.

```python
for block in response.content:
    if block.type == "text":
        print(block.text)
if response.stop_reason not in ("tool_use", "end_turn"):
    print(f"Claude stopped early: {response.stop_reason}")
    return
calls = [block for block in response.content if block.type == "tool_use"]
```